After his wife died, Harold, a retired bus mechanic, phoned a support line that he found through Claude, and the conversation helped. Two weeks later the evenings are hard again. He hesitates to dial, worried that he has already used up his turn.

It is okay to contact a crisis helpline more than once, including the helplines shown in Claude's crisis support resources. Some services do have guidelines about how often a person gets in touch, and Harold can ask the responder about their approach once he is connected.

Helplines give immediate support and are not ongoing therapy. If Harold wants longer-term help, the responder can point him toward community resources, support groups, or mental health services.